An auction house's cataloguing agent runs on Claude Managed Agents (beta) and signs in to a bidding platform. A new engineer has a note containing only the ID of that saved login and tries to build a lookup URL from it, but no top-level path for secrets appears in the API.

That is by design of the resource layout. A credential is one individual secret, and it is stored inside a vault, the container in which Anthropic manages secrets for the developer. Every credential endpoint is nested under its parent, so the vault's ID is part of each path:

```http
GET /v1/vaults/{vault_id}/credentials/{credential_id}
```

Create, list, update, delete, archive and validate calls begin with the same prefix, `/v1/vaults/{vault_id}/credentials`. The engineer should add the vault ID to the note. Raw requests also carry `anthropic-beta: managed-agents-2026-04-01`.